**Cross-session messages turned away until an administrator steps in**

A Claude Code warning that cross-session messages are being turned away until an administrator makes a fix points to a bad value in managed settings. There, Claude Code falls back to its most restrictive choice, `refuse`, for any value it can't recognize, whereas a user, project, local, or `--settings` file has such a value ignored. The administrator needs to correct the `crossSessionInbound` key, whose valid values are `"accept"`, `"hold"`, and `"refuse"`.